**Doc comments in the Anthropic SDK for Rust**

Public items in the Anthropic SDK for Rust have a doc comment whose first line stands alone, because an editor's hover shows that line first. A `# Errors` heading in the comment names what can go wrong. Doc links are written `` [`Type`] ``, with the type's name in backticks inside square brackets, so that rustdoc checks them. The CLAUDE.md file of anthropics/anthropic-sdk-rust lists these conventions among its style notes.